**"Use Option as Meta Key" and Claude Code on macOS**

"Use Option as Meta Key" is the usual label of the terminal setting that makes a macOS terminal send Option as a modifier. Meta is the historical Unix name for the key now labeled Option or Alt. Claude Code needs this for shortcuts such as Option+Enter (newline) and Option+P (switch models), which do nothing in most macOS terminals until the setting is enabled. In Ghostty, Kitty, and other terminals, look in the terminal's configuration file for an Option-as-Alt or Option-as-Meta setting.